**Worked example: classifying a script's Claude Admin API requests**

A team audits a setup script for its Claude Console organization, looking for sensitive actions, the requests to send with an access token because they can change access, weaken protections, or move data. Paths that lack `/v1` follow `https://api.anthropic.com/v1/organizations`.

**Request 1:** `POST /api_keys/{api_key_id}` with this body:

```json
{"status": "active"}
```

It enables an API key, so it is sensitive, exactly like `POST /api_keys/{api_key_id}/enable`.

**Request 2:** `POST /workspaces` with `external_key_id`. It sets the workspace's external key and is sensitive. Sending the field to `POST /workspaces/{workspace_id}` would be too, as would creating the key with `POST /external_keys` or changing it with `POST /external_keys/{external_key_id}`.

**Request 3:** `POST /workspaces/{workspace_id}` with `inference_data_privacy`. That field sets External Storage or human review for the workspace, which is sensitive here and on `POST /workspaces`.

**Request 4:** `POST /providers/google/projects/{project_number}/data_controls`. It sets encryption keys or buckets for Claude Models on Google Cloud (Google managed) and is sensitive.

**Request 5:** `POST /v1/user_profiles/{user_profile_id}/providers/google/data_controls`. This applies the same kind of settings to a single user profile. It is the only sensitive action outside `/v1/organizations`, so the script must not prepend that prefix. Its scope differs as well: the token needs `user:developer` or `workspace:developer`, where requests 1 to 4 take `org:admin`.